Lena wants Claude Code to keep working until a changelog exists. Her check writes "No such file: CHANGELOG.md" to stderr, prints nothing else, and exits 2. Claude ends its turn regardless.

Her check is a hook on the `Stop` event, and she has hit a special rule. For `Stop`, `SubagentStop`, `TaskCompleted` and `TeammateIdle` hooks, and for a plugin's `UserPromptSubmit` hook, Claude Code looks at the output of an exit 2. When stdout is blank and stderr contains `No such file` or `can't open`, in any letter case, it assumes the hook script itself is missing and treats exit 2 as a non-blocking error.

If the script path really is wrong, correcting it is the fix. Lena's path is fine, so she prints `decision: "block"` JSON with a `reason` on stdout and exits 0:

```bash
echo '{"decision": "block", "reason": "CHANGELOG.md is missing"}'
exit 0
```